**The `setup-dev` example skill**

`setup-dev` is an example custom skill in the skills reference of the claude-code-setup plugin (anthropics/claude-plugins-official) that onboards new developers. It bundles a script at `scripts/check-prerequisites.sh` and sets `disable-model-invocation: true`, meaning only the user can invoke it. Its SKILL.md walks Claude through five steps and a closing report:

```yaml
1. Check prerequisites: `bash scripts/check-prerequisites.sh`
2. Install dependencies: `npm install`
3. Copy environment template: `cp .env.example .env`
4. Set up database: `npm run db:setup`
5. Verify setup: `npm test`

Report any issues encountered.
```